# Decision guide: default UI or custom UI in a Zoom Meeting SDK app for iOS

A developer integrating Zoom's Meeting SDK on iOS has two interface options, the default UI (user interface) and a custom UI. The Meeting SDK iOS Guide, which ships in the partner-built Zoom plugin for Claude in the GitHub repository anthropics/knowledge-work-plugins, takes a position on the choice.

**Does the user experience require a custom UI?**

- If it does not, stay with the default UI.
- If it does, move to a custom UI, and do so only where that requirement applies.

User experience is the one test that the guide names for leaving the default UI.

**Are both options documented?** Both are. The guide's stated documentation coverage takes in a feature track for the default UI and a feature track for the custom UI. Alongside those, it lists setup/get-started pages, PKCE/start/join/auth material, and FAQ/error-code pages. Its API reference snapshot holds member lists, file references and class/protocol maps.

**Which SDK package was checked?** The local package used for validation was `zoom-sdk-ios-6.7.5.33005`, which includes the `MobileRTCSample` sample together with Objective-C sample presenters.

**What else should the integration include?** A separate recommendation in the guide is to add explicit diagnostics for permissions and for the audio route. That item stands on its own in the list of practical guidance and is not tied to either UI option.